**One app of ours runs Claude Sonnet 5.5, the other Claude Sonnet 5.6, and both are headed to Claude Opus 5.6. How do their Sonnet-specific changes compare?**

They overlap on model references. In both apps, replace any Sonnet model that you name as an advisor or as a fallback (the model that retries a refused request). Claude Opus 5.6's permitted fallback models are `claude-opus-5-5`, `claude-opus-5`, and `claude-opus-4-8`.

The Claude Sonnet 5.5 app has more to do:

- Remove the `between_tools` thinking type.
- Set the effort level explicitly.
- If it runs on Amazon Bedrock, swap the `computer_20251124` tool for the computer use toolset.

Those three items aren't on the Claude Sonnet 5.6 checklist.